**`precompute_reuse` on the Claude Code compaction event**

`precompute_reuse` is an attribute of the `claude_code.compaction` OpenTelemetry event. Auto-compaction in Claude Code can prepare a summary in the background before the context window fills, and this attribute records whether a given compaction reused that prepared summary. It is set in only two cases: when `trigger` is `"manual"`, or when `trigger` is `"auto"` for an idle compaction in an interactive terminal session. Other compaction events do not set it.